**How the model parameter got enum typing in TypeScript**

Choosing a Claude model in the Anthropic TypeScript SDK happens through the model param, and on 2023-07-19 that param gained a flexible enum. The release responsible was version 0.5.7, which also exported the `ClientOptions` interface and dropped the unneeded `qs` dependency. That date came before the messages endpoint, which arrived in 0.11.0 on 2023-12-19.